An archivist's developer, Kwame, is exposing scanned letters through a Model Context Protocol (MCP) server. He has been cramming a friendly label and the file size into each item's name, which looks messy in a picker.

A resource definition in MCP specification 2026-07-28 has separate fields for those details. Every definition includes `uri`, the unique identifier, and `name`. The remaining fields are optional:

- `title`: a human-readable name for display
- `description`: text describing the resource
- `icons`: an array of icons for user interfaces
- `mimeType`: the MIME type
- `annotations`: hints for clients about use or display
- `size`: the size in bytes

Kwame can keep `name` short, move the friendly label into `title`, and report the byte count of each scan in `size`.